**Fixing a worktree hook whose path is rejected**

When a hook that creates worktrees for Claude Code prints a path running through a symlink within the project, that path gets refused. The fix is for the `WorktreeCreate` hook to output the real path rather than the linked one. The refusal comes from EnterWorktree, which began behaving this way in version 2.1.325, released on November 13, 2026.